The maintainer of an open-source starter kit for board-game rulebook writing receives a pull request that edits the README. A contributor has added a sentence guessing that, while the agent service as a whole may not be HIPAA eligible, the part that grades and retries drafts might be treated separately.

She should reject that sentence. The grade-and-retry part is outcomes, a beta feature of Claude Managed Agents in which a session works toward a described result and a grader scores it against a rubric. Outcomes are not eligible for HIPAA, and the ineligibility applies to all Managed Agents sub-features, so no piece is carved out. The exception for self-hosted Managed Agents under Legacy ZDR concerns zero data retention only and is not a HIPAA exception. A correct README line would read: "Claude Managed Agents, including outcomes, is not HIPAA eligible."